Lab machines and computing clusters that were linked to the old standalone app have to be configured a second time once a researcher switches to working in Claude. Anthropic flagged this step in its December 15, 2026 announcement that Claude Science, its scientific research product, was leaving its standalone app for Claude on web and desktop.